**The `kubectl get` check for `v1beta1`**

This command confirms that GKE serves the Agent Sandbox `v1beta1` API in step 1 of the self-hosted Claude Managed Agents sandbox migration from `v1alpha1`:

```bash
kubectl -n cma get sandboxes.v1beta1.agents.x-k8s.io,sandboxclaims.v1beta1.extensions.agents.x-k8s.io,sandboxtemplates.v1beta1.extensions.agents.x-k8s.io,sandboxwarmpools.v1beta1.extensions.agents.x-k8s.io
```

Continue with the move as soon as it returns no error. A `conversion webhook` error in the first few minutes calls for a retry.